`createReconciliationGapFillRule` is the TRES Finance mutation that creates an auto gap-fill rule. Its `interval` is an enum with the values `DAILY`, `WEEKLY` or `MONTHLY`. Since `internalAccountId` must be an Int, the tres-recon-gaps skill of the TRES Finance plugin for Claude Code passes `parseInt(belongsTo.id)`.

```graphql
mutation CreateGapFillRule(
  $name: String!
  $assetId: String!
  $internalAccountId: Int!
  $interval: Interval!
  $startDate: Date!
  $endDate: Date!
) {
  createReconciliationGapFillRule(
    name: $name
    assetId: $assetId
    internalAccountId: $internalAccountId
    interval: $interval
    startDate: $startDate
    endDate: $endDate
  ) {
    success
    message
    ruleId
  }
}
```